Getting an approved social post into HubSpot means pairing its caption with its image and a send time. The caption goes in `content.body`, the permanent URL of the exported Canva PNG goes in `attachments`, and `scheduledAt` takes an ISO 8601 datetime that Claude checks is in the future before calling. `channel` holds the HubSpot account ID matching the calendar's channel, and `status` is `SCHEDULED`. That HubSpot Social API POST is made per `Canva (social)` row by the canva-creator skill in Anthropic's small-business plugin.